**A mild reaction can still be a serious adverse event**

A Grade 1 reaction, the mildest level on the CTCAE v5.0 severity scale, becomes a serious adverse event (SAE) if it requires hospitalization, since hospitalization is one of the SAE criteria. The grade and the SAE status are two separate judgments, and a low grade does not rule out seriousness. Anthropic's clinical-trial-protocol skill, part of the healthcare plugin in the anthropics/healthcare repository, uses this case to stress that severity and seriousness are not the same thing.